**Which Anthropic.Aws release supports API version 2026-10-21?**

For C# developers who use the Anthropic SDK's AWS package and need API version 2026-10-21, support for that version arrived as a change marked breaking. The package release that brought it came out on the date the API version is named for, 2026-10-21. That release was version 1.0.0 of Anthropic.Aws, the package that has included a client for Claude Platform on AWS since version 0.4.0.